`offline_access` determines whether the Linked billing (beta) code exchange returns one OAuth token or two. The response has an `access_token`, which belongs to the customer, is separate from your service account's token, and can bill only that customer for up to 1 hour. A `refresh_token`, used to get new access tokens, is added only if you asked for `offline_access`. Both are secrets and should be stored that way. You can't get the refresh token again unless you unlink the customer and they link once more.